**Checklist: which attributes to read when traces are not where you expect**

The Anthropic Terraform provider (public beta) includes the data source `anthropic_beta_telemetry_destination`, which reads one OpenTelemetry destination by its `destination_id`. A destination is an OTLP/HTTP endpoint that belongs to an organization, and a workspace's spans go to every enabled destination that covers it. The attributes below are all read-only in the data source.

1. **Check coverage.** Read the `workspaces` block, which says which of the organization's workspaces the destination covers. Its nested attributes are `all`, `exclude` and `include`.

2. **Check that traces are on.** The Boolean `traces.enabled` states whether the destination receives traces. When it is false, the destination still keeps its other settings, so the presence of a URL or a size limit does not show that traces are being received.

3. **Work out the real address.** If `traces.endpoint_url` has a value, that value is the full URL the API posts traces to, exactly as registered. If it is `null`, the destination has no such URL, and the API posts to the destination's top-level `endpoint_url` with `/v1/traces` appended.

4. **Check what the spans carry.** The String `traces.content_mode` states what exported spans contain. It is either `"metadata_only"` or `"content"`.

5. **Look at recent deliveries.** Under `delivery_health.traces`, `last_error` describes the most recent failed delivery, and a later success doesn't clear it. If `last_success_at` is later than `last_error_at`, a delivery has succeeded since that failure.